A data scientist who works in Google Cloud every day has a project and a workspace ID for Claude, but she can't tell where either value belongs in a request. For the Claude Messages API on Google Cloud (Anthropic managed), both go in the URL path, and a `gcloud` access token is sent as a bearer token. Here is the curl call with a shortened body:

```bash
curl https://claude.googleapis.com/v1/projects/$ANTHROPIC_GOOGLE_CLOUD_PROJECT/locations/global/workspaces/$ANTHROPIC_GOOGLE_CLOUD_WORKSPACE_ID/invoke/v1/messages \
    -H 'Content-Type: application/json' \
    -H 'anthropic-version: 2026-10-21' \
    -H "Authorization: Bearer $(gcloud auth application-default print-access-token)" \
    --max-time 600 \
    -d '{
          "max_tokens": 1024,
          "messages": [{"content": "Hello, world", "role": "user"}],
          "model": "claude-opus-5-5"
        }'
```

The host is `claude.googleapis.com`. The project follows `/projects/`, the workspace ID follows `/workspaces/`, and the path ends in `/invoke/v1/messages`. The shell runs `gcloud auth application-default print-access-token` and inserts its output into the `Authorization` header.